**Q: If I accidentally paid a supplier twice, three weeks apart, month-end-prep would miss it, wouldn't it?**

Yes, with the default window it would. The month-end-prep skill in Anthropic's Small Business plugin flags duplicates posted within 5 calendar days of each other, and it says of that limit: "The 5-day window is a filter, not a guarantee." Five days catches the same charge keyed twice without drowning the owner in recurring weekly bills, but a real double payment three weeks apart slips through.

For that reason the skill instructs Claude to state what was scanned, in words such as "repeats within 5 days." When you are suspicious about a particular vendor, Claude is told to widen the window for that vendor rather than call it clean.